**Q: claude-for-manufacturing: where is a paused RFQ stored between sessions?**

On the private Open work page. Chain 1 of Anthropic's claude-for-manufacturing plugin, the RFQ-to-quote chain, waits days for a customer, so the intake form itself serves as the state. This form, the record that the `customer-inquiry-intake` skill emits for each inquiry, is saved under this name pattern:

```
inquiries/<customer-slug>-<rfq_reference>.intake.txt
```

For the customer Example Hydraulics and the reference EH-RFQ-0912, the file is `inquiries/example-hydraulics-EH-RFQ-0912.intake.txt`. The intake form contract says it is never saved in the workspace or the export folder.